On a Tuesday afternoon, an administrator at a marketing agency reduces how much configuration Claude Desktop saves on laptops. She starts drafting a message that asks all staff to quit and reopen the app so that the change takes hold.

The message isn't needed for trimming. She turned on **Keep only your organization ID and restrictions on disk** in the Enterprise Admin Console, which cuts the on-device configuration copy down to the organization ID and restrictions. A running app trims its copy at its next configuration check, every 10 minutes by default, without a relaunch. An app that isn't running, such as one on a vacationing colleague's laptop, trims its copy at the next launch that downloads the configuration. Releases before Claude Desktop 2.7032.0 ignore the switch and keep the whole configuration except secrets.